Long research sessions keep arriving incomplete in a venture fund's knowledge base. The importer for Claude Enterprise cloud sessions resumes each run from the latest activity time that it saw in the previous response.

That cursor is unsafe on the Compliance API's `GET /v1/compliance/apps/sessions/remote` with `order_by=updated_at`. The `updated_at` value can trail the real activity, by 1 hour or more during a long turn. One session's time can also be stored after another session's later time.

The importer should record when each run starts and set the next `updated_at.gte` to about 2 hours before the start of the last completed run. If that run began at 10:00 UTC, the next one asks from about 08:00 UTC.

A run counts as complete once it has reached a `null` `next_page` and its transcripts have been fetched. The first listing in the default order counts as a run.